`code_execution` is the Claude API tool that lets Claude run Bash commands and work with files in a sandboxed container. Its whole definition fits on one line and takes no additional parameters:

```json
{"type": "code_execution_20250825", "name": "code_execution"}
```

Once that entry is in the request's `tools` list, Claude automatically gains two sub-tools. `bash_code_execution` runs shell commands. `text_editor_code_execution` views, creates, and edits files, and that includes writing code. Neither sub-tool needs its own entry in the request.